# Audit checklist: plugins, extensions and developer features in Claude Desktop

This checklist covers the managed configuration keys that changed in October 2026 and affect what can be added to or run in Claude Desktop.

- [ ] **Desktop extensions use the current names.** v2.37337.1 (2026-10-13) stopped recognizing `isDxtEnabled` and `isDxtSignatureRequired`, and showed no deprecation notice. Set `isDesktopExtensionEnabled` and `isDesktopExtensionSignatureRequired`. Without the first, third-party deployments had extensions off while standard deployments allowed them. Without the second, unsigned extensions loaded.

- [ ] **Developer Mode has a deliberate value.** The boolean `developerModeEnabled` (Allow Developer Mode) arrived in v2.37337.1. For local-file or bootstrap configuration, it belongs under `workspace`:

```json
{
  "workspace": {
    "developerModeEnabled": true
  }
}
```

- [ ] **Local MCP servers are sorted by origin.** With `isLocalDevMcpEnabled` at `false`, v3.1623.0 (2026-10-20) also stopped three groups of local Model Context Protocol servers. The first came from plugins, counting the organization's marketplaces but not the org-plugins directory. The second came from Claude Code's `managed-mcp.json` and used `${VAR}`, a rule that v3.1623.4 (2026-10-22) lifted for variables confined to `env` values. The third, in Code, came from Claude Code's own configuration files.

- [ ] **Automatic plugin reinstalls are expected.** In v2.42304.0 (2026-10-15), `claudeAiImport.automatic3pImport` began reinstalling optional plugins without asking. It covered plugins that the user had switched on from any optional `allowedPluginMarketplaces` entry whose source was the same in the old and the new organization. Compare the marketplace sources of both organizations to see which plugins qualify.